**I dropped down to `tool_runner()` and built `AgentToolContext` with only `workdir`. Should I expect the agent's skills to appear on disk?**

Give it two more arguments. In a self-hosted Claude Managed Agents sandbox, `AgentToolContext` handles the skills download when it receives both `client` and `session_id`, as in `AgentToolContext(workdir=, client=, session_id=)`.

The skills attached to the agent are placed in `{workdir}/skills/<name>/` before tool calls begin. With a working directory of `/workspace`, that means `/workspace/skills/<name>/`.

Permissions are handled along the way, since the SDK and the `ant` CLI both mark downloaded skill files executable automatically. The job falls to you only when you implement the skills download yourself, and in that case you set the file permissions in your own code.